A ski resort runs a guest-questions kiosk through the Messages API and a lift-maintenance scheduling agent on Claude Managed Agents. Both were configured for quick responses, and the developer wants to keep every speed-related setting while moving both to Claude Fable 5.2.

The kiosk can use fast mode: Claude Fable 5.2 and Claude Mythos 5.2 support it in Messages API requests, though the platforms are listed separately for each model, so the developer confirms that the kiosk's platform is covered.

The scheduling agent is different. If a Managed Agents agent's `model` object contains this setting, it has to be removed when the agent moves to either 5.2 model:

```text
speed: "fast"
```

Priority Tier isn't an option for either workload after the move, because neither Claude Fable 5.2 nor Claude Mythos 5.2 is supported on it.